Rejection by configuration validation, a startup warning, or a documented description of the joint effect each shows that a developer foresaw how certain options interact. Any one of them is enough for the combination to be logged as known instead of reported, no matter what its effect is. These known entries demonstrate coverage and never appear among findings under the rules of the Configuration Interaction Audit, stage 3 of the Claude Security plugin's attack-surface-analysis skill for Claude Code.